While moving a tutoring app to Opus 5.5 on the Claude API, Elena copies a comment from her old config that says which thoroughness level the model uses when none is set. She plans her latency tests around that old assumption.

The setting is effort, which controls how many tokens the model spends on thinking, text and tool calls. Available effort levels and their defaults vary from model to model and from generation to generation, so a note written for one model cannot be trusted for another. For Opus 5.5, the default is medium.

Elena should therefore treat medium as her baseline on Opus 5.5, with low as a step down and high as a step up. To test a level, she sets the top-level `output_config.effort` on the request. If she later moves to a different model or generation, she needs to confirm its levels and default again.